**Redirect URIs off the homepage's domain**

Take a Linked billing app with its homepage on `app.example.com` and a redirect URI on `auth.example.com`. Under the usual publishing rule, that homepage doesn't cover the sibling subdomain. When Anthropic invoices the developer's organization for its API usage, the mismatch doesn't block publishing, since the redirect URI rule is lifted for that organization's app. This exemption in the Claude Platform OAuth beta comes with invoiced billing.